**Q: My understanding is that the estate brief won't treat a will as valid-and-signed just because a copy has been uploaded. Right?**

That's right. For each key estate document, the estate-and-tax-brief skill in Anthropic's Claude for Financial Advisors plugin requires Claude to report "whether it is actually signed and executed, not merely on file". The key documents are the will, trust agreements, powers of attorney and healthcare directives. Each status is taken from the document inventory as the estate platform (for example Wealth.com) reports it. The skill forbids inferring execution status from the type of document or from its presence in the file, so an uploaded will is reported with whatever status the inventory gives it.